**Q: Why would a Claude Security gate patch have a name starting with `waiting-`?**

That prefix marks a gate that changes behavior for some non-default configuration. A gate is a patch that cuts off code reachable by default but unused by default. Stage 1 (Default Attack Surface Reduction) of the Claude Security plugin's attack-surface-analysis skill tells Claude to pause and ask the user before including such a gate, and to deliver its patch with a `waiting-` name. A gate that refuses any input accepted today falls into this group in three cases:

- a default install also uses the handler for that input;
- no option lets the input through again;
- the target's own files name an older client that sent it.